**Generate Diagnostic Report** is a Claude Desktop menu command that Claude for Government users run when their help desk asks for a diagnostic report. The path is **Help > Troubleshooting > Generate Diagnostic Report**, followed by a click on **Export to file**. On Windows and Linux, **Help** is inside the application menu (☰). The user should review what the report contains before sharing the file or attaching it to a ticket.